# Test plan: a Python client that consumes unvalidated tool input

This plan covers a client that uses the Claude API Python SDK with fine-grained tool streaming, in which tool input is sent unbuffered and unvalidated. The tool definition adds `"eager_input_streaming": True` alongside `name`, `description` and `input_schema`. The code under test assumes one tool call per response:

```python
import json

def collect(client, tools, messages):
    raw = ""
    with client.messages.stream(
        model="claude-opus-5-6",
        max_tokens=65536,
        tools=tools,
        messages=messages,
    ) as stream:
        for event in stream:
            if event.type == "input_json":
                raw += event.partial_json
        final_message = stream.get_final_message()
    return raw, final_message

def safe_parse(raw):
    try:
        return json.loads(raw)
    except json.JSONDecodeError:
        return None
```

| Case | Setup | Expected result |
|---|---|---|
| Early output | Large parameter, field set to `True` | Fragments start when Claude begins the parameter; they are typically longer, with fewer breaks inside words |
| Baseline | Field removed, no `fine-grained-tool-streaming-2025-05-14` beta header | The large parameter stays silent until it is fully generated |
| Normal finish | Valid input | The `tool_use` block in `final_message.content` holds the complete input in `block.input` |
| Invalid JSON | Malformed string passed to `safe_parse` | It returns `None`, and the caller handles the input, which can be returned to Claude |
| Truncation | Stop reason `max_tokens` | The parameter may end midway; the guarded parse does not crash |
| Strict tool cut short | Block still open, stop reason other than `tool_use` | The tool does not run, and the next request omits the open block |

The invalid JSON and truncation cases exist because the API does not check the input before streaming it, so the client accumulates the pieces and protects the parse. The last case reflects that a strict tool call's block can stay open with incomplete input.